The second terminal in a Docker Compose restore of self-hosted Claude Managed Agents is reserved for your client. After starting the old server, you open it, point your client at your server, and correct the restored records from there. One command is off limits in it: `docker compose`. Running it in that terminal would pass your client's variables to the server. Starting the rest of the stack later happens back in the first terminal.